**One workspace shows Encryption key, another doesn't**

*Two Claude workspaces, same organization. One has an Encryption key setting and the other has nothing. Bug?*

Probably not a bug. Compare the data retention choice on the two workspaces. The **Encryption key** setting, which is where you attach a customer-managed encryption key (CMEK), exists only on a workspace that retains data. A workspace that doesn't retain data never shows it.

To get the setting on the second workspace, select **Standard data retention** for that workspace first. The requirement is about the individual workspace, so the fact that one workspace already retains data and displays the setting doesn't make it appear on the other.